Who decides whether a Go tool's output gets cached under the Claude SDK's beta tool runner? The tool's own handler does. The runner currently gives no access to `cache_control` on the wrapping `tool_result` block, so the handler marks the text block it returns in the `OfText` field of its content union, using `anthropic.NewBetaCacheControlEphemeralParam()`:

```go
func(ctx context.Context, input SearchDocumentsInput) (anthropic.BetaToolResultBlockParamContentUnion, error) {
	return anthropic.BetaToolResultBlockParamContentUnion{
		OfText: &anthropic.BetaTextBlockParam{
			Text:         fmt.Sprintf("Found 3 documents matching: %s", input.Query),
			CacheControl: anthropic.NewBetaCacheControlEphemeralParam(),
		},
	}, nil
}
```